**Ready-made GitLab workflows on top of the connector**

Once its token is saved, the GitLab connector in Claude Tag functions with nothing else attached. An admin who also wants ready-made workflows, and wants Claude to know how to call the GitLab API, can look in the organization's plugin library. When the library has a GitLab plugin, attaching it wherever GitLab applies provides those additions.